Two tasks send a Microsoft Foundry customer to the Claude API itself. Creating user profiles happens on the Claude API, because Claude in Microsoft Foundry does not offer the `/v1/user_profiles` endpoints. An app that uses Claude sign-in must likewise be created in an organization on the first-party Claude API, since Foundry has no support for the feature named Signing in with Claude.